# Decision Guide: Which Endpoint and Which Filter for Claude Enterprise Cost

## First choice: the endpoint

Anyone starting a new integration should pick `GET /v1/organizations/analytics/cost` in the Usage and Cost Analytics API. The Claude API's `GET /v1/organizations/analytics/cost_report`, called Get Cost Over Time, is one of the legacy Claude Enterprise usage and cost reports. It reports USD cost over a date range in minute, hour or day buckets, and it requires both a Claude Enterprise plan and a key scoped `read:analytics`. The rest of this guide is for integrations that still call it.

## Second choice: filter or group

A filter narrows which usage counts. A `group_by[]` dimension breaks each time bucket into separate rows.

| Question is about | Filter | Accepted values | Breakdown |
|---|---|---|---|
| Context-window pricing tier | `context_windows[]` | `0-200k`, `200k-1M` | `group_by[]=context_window` |
| Inference mode | `speeds[]` | `fast`, `standard` | `group_by[]=speed` |
| Inference region | `inference_geos[]` | `global`, `us`, `not_available` | `group_by[]=inference_geo` |
| Model | `models[]` | strings; all models by default | `group_by[]=model` |
| Slack channel of origin | `slack_channel_ids[]` | strings | `group_by[]=slack_channel_id` |
| Specific users | `user_ids[]` | tagged user IDs | no `user_id` dimension |

Choose `not_available` when you want the rows whose region is unset.

Filters and groups can address different dimensions in one request. This one keeps fast-mode usage and splits it by region:

```
GET /v1/organizations/analytics/cost_report?starting_at=2026-03-01T00:00:00Z&speeds[]=fast&group_by[]=inference_geo
```

All array parameters on the endpoint share a ceiling of 100 items, so a list of 150 user IDs does not fit into a single `user_ids[]` request.